For someone who wants to find a passage in a transcript, get a summary of a meeting, pull out quotes, or cut a clip from a recording, the Claude plugin marketplace on claude.com has an entry built for those jobs. The same entry also handles the management of Speak AI media, and it carries out all of this over MCP (the Model Context Protocol). That plugin is called Speak AI, and its developer is Speak AI.